After a week away, a portfolio manager wants to know whether any watched company filed something new, and he doesn't want to question an agent ticker by ticker. The scheduled weekly memo in Anthropic's Research Desk workshop, a Claude Managed Agents sample, does that work.

Each run has three steps. It checks the watchlist for SEC filings newer than the desk's notes. It refreshes the memory store, the desk's shared long-term knowledge that is mounted into sessions as a filesystem, for anything new. Then it writes a weekly memo to `/memos/`.

He reads the memo in the web console's **Memory** tab. To see how the desk's knowledge built up, he opens **History** in the same tab, which shows every note written by every analyst across every run.